# How to stream extended thinking from Claude Sonnet 5.5 in Python

Extended thinking lets Claude reason in thinking content blocks before it writes its final answer. With the Anthropic Python SDK you can handle that reasoning as it arrives instead of waiting for the whole response.

**1. Open the stream.** Use `client.messages.stream` in a `with` statement. On Claude Sonnet 5.5, the thinking `display` setting defaults to `"omitted"`, which returns empty thinking text, so request `"summarized"` to get a readable summary.

**2. Note which block is starting.** A `content_block_start` event announces a new block, and `event.content_block.type` names its kind, such as `thinking`, `redacted_thinking` or `text`. Keep the value in a variable so you can tell later which block ended.

**3. Separate reasoning from answer.** Both arrive as `content_block_delta` events. When `event.delta.type` is `thinking_delta`, read `event.delta.thinking`; when it is `text_delta`, read `event.delta.text`.

**4. Handle the two endings.** `content_block_stop` closes only the current block, while `message_stop` closes the entire message.

```python
import anthropic

client = anthropic.Anthropic()

with client.messages.stream(
    model="claude-sonnet-5-5",
    max_tokens=16000,
    thinking={"type": "adaptive", "display": "summarized"},
    output_config={"effort": "xhigh"},
    messages=[{"role": "user", "content": "List every ordering of A, B, C, D in which A precedes C and B is not adjacent to D."}],
) as stream:
    current_block_type = None
    for event in stream:
        if event.type == "content_block_start":
            current_block_type = event.content_block.type
        elif event.type == "content_block_delta":
            if event.delta.type == "thinking_delta":
                print(event.delta.thinking, end="", flush=True)
            elif event.delta.type == "text_delta":
                print(event.delta.text, end="", flush=True)
        elif event.type == "content_block_stop":
            print(f"\n--- Finished {current_block_type} block ---")
            current_block_type = None
        elif event.type == "message_stop":
            print("--- Message complete ---")
```

Thinking on Claude Sonnet 5.5 is adaptive, so the model can decide that a prompt needs no reasoning, most often on easy prompts and at lower effort. The response then has no thinking block, and the loop should not depend on seeing one.